`GET /v1/organizations/spend_limit_increase_requests/{id}` returns one spend limit increase request, which is a member's request for a higher spend limit, by its ID. The endpoint is in the Spend Limits API, available to Claude Enterprise organizations only, and it requires an Enterprise Admin API key with the `read:spend_limits` scope. The Python SDK offers it as a beta method:

```python
client = anthropic.Anthropic()

increase_request = client.beta.organization.spend_limits.increase_requests.retrieve(
    "slir_01AbCdEfGhIjKlMnOpQrSt"
)

print(f"id: {increase_request.id}")
print(f"status: {increase_request.status}")
```